A backend developer named Tomás is adding a "remove this file" action to his company's internal admin console. The action has to erase one document from a Claude project, and he needs to know which URL to call and which HTTP verb to use.

The Delete project document endpoint of the Compliance API, part of the Claude API, covers this. The method is DELETE, the host is `https://api.anthropic.com`, and the path is `/v1/compliance/apps/projects/documents/{document_id}`. Put together, the request line looks like this:

```
DELETE https://api.anthropic.com/v1/compliance/apps/projects/documents/{document_id}
```

Tomás replaces `{document_id}` with the ID of the document to remove. The call hard-deletes the project document permanently, so he decides to put a confirmation dialog in front of the button in his console.